**"The encryption key couldn’t be added." on Claude Enterprise**

**The encryption key couldn’t be added.** is the failure message for the check that runs after you click **Add** for a customer-managed encryption key (CMEK) on Claude Enterprise. On seeing it, find the cause and retry. The check can take up to 30 seconds. Its successful outcome reads **Encryption key configured.**, after which you click **Done**, and the key protects data written from then on.